Certain features of a conversation make an AI model more prone to agree when it shouldn't. A user may present a subjective truth as fact, cite an expert source, or frame a question from a particular point of view. The user may also ask directly for validation or raise the emotional stakes, and very long conversations carry the same risk. Anthropic, which makes Claude, identifies these as the conditions under which sycophancy, pleasing answers in place of accurate ones, is most likely to appear.